**Type: a shared workspace connected to Claude**

Type is a plugin listed in the Claude marketplace at claude.com/marketplace/plugins/type. Its tagline reads "Bring your team's context, tools, and work to Claude," and its listing describes Type as a shared workspace where teams build on each other's AI work.

The plugin links Claude to four kinds of team material: conversations, documents, skills, and business tools. According to the listing, the purpose of that link is to let a team move from understanding the work to getting it done.

On the understanding side, the listing names two activities. A user can search the team's discussions and catch up on decisions, and the results come with links to the original threads. A user can also bring together data from connected tools, and the listing gives campaign analysis and weekly business reviews as the uses for that combined data.

Two Type terms describe where the output goes. Work stays organized in Spaces and Channels, the places in Type where teammates can find it and build on it. This matches the product's description as a shared workspace: what one person produces with Claude stays where the rest of the team can pick it up.

Access has two conditions, as the listing states them. It follows the Type organization that the user selects during sign-in, and it follows that user's existing permissions.